# Design note: a custom sandbox worker on Google Cloud

**Context.** Our agent uses Claude Managed Agents (beta) through Claude Models on Google Cloud (Anthropic managed), with a self-hosted environment: a queue of sessions whose tool calls run on our hosts. The process that serves the queue is called a worker.

**Worker implementation.** On this platform we write the worker ourselves in place of running a prebuilt one. It talks straight to the Environments Work endpoints and signs in with Google Cloud credentials. Its setup input is the environment ID. We generate no environment key and install no `ant` CLI on the worker host. The developer machine that creates sessions and reads queue stats still needs either the `ant` CLI or an SDK.

**Permissions.** The worker's Google Cloud identity receives `roles/claude.user` on the project. Every permission a worker needs is in that role. Because the agent's tool calls execute on our side, the design must keep the worker's credentials out of their reach.

**Identity.** Each worker gets a unique ID and repeats it in the `Anthropic-Worker-ID` header on every poll for work. The connection check reads `workers_polling`, which counts only workers sending that header, and we expect a value of at least 1.

**Acceptance test.** We create a session for the environment and send this task:

```text
Write the output of "uname -a" to hello.txt in your working directory.
```

A prebuilt `ant` worker started with `--workdir /workspace` on Linux would leave the file at `/workspace/hello.txt`, and one started with `--workdir ~/workspace` on macOS at `~/workspace/hello.txt`. For our worker, we look in its own working directory. The test passes when `hello.txt` describes our host's kernel, which shows that the tools ran on that host.